Which credentials might be exposed determines how an organization reacts to an MCP tunnel incident in Claude Enterprise. If both the connect token and the setup token could be in someone else's hands, or a private key, or an Owner's account, the organization should respond to a compromise. If the possible exposure is limited to just one of the two token kinds, it should respond to a leak.